**Q: My session on a Claude Code self-hosted environment failed with `could not read Username for` and our git host's URL. I'll fix it and just open a fresh session?**

A: Fix it, but don't start a new session. That git error means the runner had no HTTPS credentials for your git host. You have two options: supply HTTPS credentials, or, if the runner host already has an SSH key, rewrite git URLs so the runner clones over SSH.

After either change, start the runner again and keep watching the session that failed. If it has already failed several times, allow several minutes for the runner to log `Picked up session`. Self-hosted environments are in public beta on Team and Enterprise plans.